The backend of a recipe-planning service talks to the Claude API over plain HTTP, and its developer wants to switch on two features that are still in beta for the same call. Beta features are enabled through a beta header: the request carries an HTTP header called `anthropic-beta`, and its value is the name of the beta. One beta needs one name:

```
anthropic-beta: mcp-client-2026-09-15
```

Several betas share the header, with commas between their names:

```
anthropic-beta: mcp-client-2026-09-15,inline-tools-2026-09-15
```

In this example the first name turns on a version of the MCP connector, which connects the Messages API to remote Model Context Protocol servers. The second, sent with it, allows adding an MCP server partway through a conversation. The recipe service only has to join the names it needs with commas and set the result as the header value.